# Troubleshooting: A Go Request to the Claude API Returns No Output

**Symptom.** A call to `client.Messages.New` in the Anthropic Go SDK comes back without an error, but there is no output to print.

```go
message, err := client.Messages.New(context.TODO(), anthropic.MessageNewParams{
	Model: anthropic.ModelClaudeOpus5_6,
	Messages: []anthropic.MessageParam{
		anthropic.NewUserMessage(anthropic.NewTextBlock("What is a quaternion?")),
	},
})
```

**Cause to check.** This request never sets `MaxTokens`. The Go SDK does not verify that required body or query fields have been filled in, so it transmits the unset field as `0`. The Claude API can accept that number and respond with no output.

**Why the zero is transmitted.** The SDK serializes request fields using the `omitzero` rules of `encoding/json` from Go 1.24 onward, where the struct tag determines whether a zero value is skipped. Required primitives like `int64` and `string`, along with required `time.Time` fields, are marked `api:"required"` and lack `omitzero`. Nothing tells the encoder to skip them.

**Fix.** Give the field a value:

```go
message, err := client.Messages.New(context.TODO(), anthropic.MessageNewParams{
	Model:     anthropic.ModelClaudeOpus5_6,
	MaxTokens: 1024,
	Messages: []anthropic.MessageParam{
		anthropic.NewUserMessage(anthropic.NewTextBlock("What is a quaternion?")),
	},
})
```

**A related mistake that looks different.** Forgetting a required field of another kind produces a missing key instead of a zero. String enums such as `Model`, maps, slices and structs other than `time.Time` all carry `omitzero`. If one of them still holds its zero value, the SDK leaves it out of the body or query, whether or not the API requires it. When you debug a request, look for a stray zero on primitives and for an absent key on these other types.